During review of a crossword-hint service on Claude Platform on AWS, a teammate adds a condition to the encryption key's policy that checks which AWS account a call comes from. It looks like a harmless extra safeguard, but afterwards the key can't be attached.

The added line is `aws:SourceAccount`, and it breaks customer-managed encryption keys (CMEK) on this platform. Anthropic's calls to the key send only the source ARN, which leaves an account condition with nothing to match.

The repair has two parts. Delete the `aws:SourceAccount` condition from both service principal statements in the key policy, not just one of them. Leave `aws:SourceArn` where it is, because that condition matches what Anthropic does send. With the policy edited, the developer attaches the key again.